**Q: If I resend a credential's secret to Claude Tag and it's the same value, that's a no-op, right?**

It isn't. The Claude Tag API (beta, Claude Enterprise organizations only) normally writes nothing for a request that alters nothing, but a request that sends a Bundle credential's secret is the exception. Such a request always moves the credential's `updated_at` timestamp, which is `updatedAt` in the Java and PHP SDKs and `UpdatedAt` in C# and Go. A newer timestamp on a credential is therefore no proof that the secret's value changed.

Replacing the secret by hand has a different effect. After a person replaces it in claude.ai, the credential's ID, which starts with `apc_`, returns `404` from the API.